The investment-proposal skill in Anthropic's anthropics/financial-services repository devotes one page of each proposal to "Fee Structure". Five items belong there: the advisory fee schedule, tiered if applicable; the underlying fund expenses; a total all-in cost estimate; how the fees compare to industry averages; and the value proposition, meaning what the client gets for the fee. It is the fifth of the proposal's six parts.